**Our remote client shows "worker exited" as soon as someone resumes an old session, even though the worker is fine. What are we mishandling?**

You're most likely reacting to a replayed `SDKWorkerShuttingDownMessage`. A resumed session in the TypeScript Agent SDK replays past instances of this message, and those should be ignored. Act on it only while streaming live.

The message (`type: "system"`, `subtype: "worker_shutting_down"`) is emitted when a worker tears down gracefully. Its purpose is to let remote clients show why the worker exited rather than waiting for a heartbeat timeout. The explanation is in `reason`, a short snake_case string that the host CLI sets, with values such as `"host_exit"` or `"remote_control_disabled"`.